Kwame's script registers a trace collector with the Claude API and then checks whether the new entry is active by comparing the returned `state` value to the text `"enabled"`. The comparison keeps failing even though the request succeeds.

The cause is the shape of the field. In a telemetry destination, the Claude API's record of an OpenTelemetry endpoint, `state` is an object, not a string. A freshly created destination comes back like this:

```json
"state": {
  "type": "enabled"
}
```

His check should read `state.type`. The object form also lets a disabled destination explain itself: when `type` is `"disabled"`, a read-only `reason` object has a `type` of `caller`, `sustained_failure`, `invalid_address`, or `redirect`. Spans produced while a destination is disabled are not delivered later.